# Reference card: where each tracing setting lives in the Anthropic C# SDK

Tracing for Claude API calls in C# is controlled from three places. A span is one timed operation in an OpenTelemetry trace, and a tracer provider is the OpenTelemetry object that collects spans and hands them to exporters.

| What you want to control | Where it is set |
|---|---|
| Who receives the SDK's spans | `AddSource` on your tracer provider |
| Whether a client emits spans | `OpenTelemetry` property of `AnthropicClient` |
| Whether content is recorded | `Traces.ContentMode`, inside the `OpenTelemetry` property |
| Which conversation a call belongs to | `OpenTelemetryRequest` option, applied with `WithOptions` |

**Destination.** `AnthropicClient` has no setting that accepts a tracer provider. Any provider that calls `AddSource` with `com.anthropic.sdk.csharp*` gets the SDK's spans, and if several providers do so, each of them gets the spans.

**Client settings.** The `OpenTelemetry` property takes one of two kinds of value: a settings object or `false`. Assigning `false` turns spans off for that client alone. To record content, pass a settings object whose `ContentMode` is `OpenTelemetryContentMode.Content`, a type found in `Anthropic.Core`.

```csharp
using Anthropic;
using Anthropic.Core;

AnthropicClient client = new()
{
    OpenTelemetry = new() { Traces = new() { ContentMode = OpenTelemetryContentMode.Content } },
};

AnthropicClient quietClient = new() { OpenTelemetry = false };
```

**Conversation settings.** A conversation ID labels the calls of a single conversation. It belongs to a different option, `OpenTelemetryRequest`, and you apply it by deriving a client and sending that conversation's calls through the result:

```csharp
var conversation = client.WithOptions(options => options with
{
    OpenTelemetryRequest = new() { ConversationId = "conv_42" },
});
var message = await conversation.Messages.Create(parameters);
```

The two names are easy to confuse: `OpenTelemetry` holds the client's trace settings, while `OpenTelemetryRequest` holds `ConversationId`.